**Memory store limit per Claude Managed Agents session**

A Claude Managed Agents session can attach up to eight memory stores. A memory store is a persistent collection of files that appears inside the agent's environment at `/mnt/memory/{store-name}`. Access is set store by store rather than once for the whole session, so one store can be `read_write` while another attached to the same session is `read_only`. Memory stores belong to the Claude Managed Agents public beta, and the API may change before general availability.